Marcus, a novelist on Claude Pro, invited his editor by email as a Commenter on a chapter outline. She could leave notes at first. Then he also switched the Claude artifact to "Anyone with the link" for some beta readers, and she could no longer comment.

People invited by email (a beta feature) with "Commenter" or "Editor" access can comment, within limits. They can't comment on any artifact that's also shared with "Anyone with the link," and they can't comment on a sheet. They also can't mention people, and they don't get email notifications about comments. Asking Claude in a comment is unavailable to them, except in a doc, where people with "Editor" access can do it.

To get her notes back, Marcus switches to "Only you"; on Pro, Max, and Ultra plans, people he invited keep their access.